If an organization suspects that its tunnel to Claude has been compromised, it is expected to tell Anthropic. The same organization is in charge of keeping the tunnel token and TLS private keys safe, setting up OAuth on its MCP servers according to the MCP spec, limiting gateway hosts and MCP servers to appropriate personnel, and following both current and subsequent guidance from Anthropic. These obligations make up the customer's side of the shared responsibility model for MCP Tunnels, a feature in private beta.